**Base URL and auth for a Claude Tag domain script?**

*Filling in a config file. Need the URL prefix, key type and beta string.*

Check eligibility first: the Claude Tag API is a beta that only Claude Enterprise organizations can use. Domain entries, the allow and block rules in a Bundle, are managed at URLs with this prefix:

```
https://api.anthropic.com/v1/organizations/claude_tag/bundles/{bundle_id}
```

Put your Bundle's ID in place of `{bundle_id}`, then append `/domains` or `/domains/{domain_id}`. The prefix is specific to one Bundle, so a script that handles several Bundles should treat the ID as a variable. Each request carries an Enterprise Admin API key along with the Claude Tag API headers, and the beta header value is `experimental-claude-tag-2026-10-21`.